Two hours into a debugging session with Claude Code, Aisha has three ideas for fixing a race condition. Handing any of them to a fresh helper would mean retyping everything she and Claude have learned, and she has started pasting long summaries to get around that.

A fork removes the need for those summaries. In Claude Code, a fork is a subagent that inherits the entire conversation so far instead of starting fresh. It suits two cases: when any other subagent would need too much background to be useful, and when you want to try several approaches in parallel from the same starting point. Aisha's situation is both.

She starts a fork by typing `/subtask` followed by a task, once per idea:

```text
/subtask try fixing the race condition with a lock
```

When agent view is turned off, `/subtask` isn't available and `/fork` starts the forked subagent instead.